**Q: I understand PR Review Toolkit can find missing tests and also rank which ones matter most. Correct?**

Yes, that is correct. The agent responsible is PR Test Analyzer, one of six agents in the PR Review Toolkit plugin listed in the Claude plugin marketplace. It does two things: it identifies gaps in test coverage, and it prioritizes the missing tests by impact. A prompt along these lines triggers it:

```
Check if the tests cover all edge cases
```

Test coverage is the aspect of code quality that PR Test Analyzer handles, while the plugin's other five agents cover comments, error handling, type design, project guidelines and simplification.